**`hotkey` conflicts between Claude Code mods in the band**

A button's `hotkey` stops working in the terminal when another mod's row in the band, the area above the Claude Code prompt where mods draw, uses the same key. In that case the key presses neither button. Turn off the other mods that draw rows, one at a time, until the key works. Then change your button's `hotkey`, or ask the other mod's author to change theirs.